Suppose a plant's production export runs from 1 to 31 August while its ERP pull runs from 1 August to 3 September. Anything dated in the non-overlapping days has no possible partner, however clean its key is, because the other export simply stops earlier. Nothing is wrong with the records themselves; the gap lies in coverage. The mismatch reference for the data-consolidate skill in Claude for Manufacturing uses exactly this case to illustrate the join failure it names Class 7, "Date-window mismatch".